Finding out whether a given Claude feature works through Amazon Bedrock's InvokeModel or Converse API takes two steps. Locate the feature in Claude Platform's Features overview, then read the Availability section on that feature's page. The entry to look for is not named after either API. It carries the endpoint's name and reads Amazon Bedrock (`bedrock-runtime`).